# Reading the result of an automatically resumed call

With Resumable Messages (beta, header `resumption-2026-10-08`), one turn can consist of several responses joined by resumption tokens. The Claude SDK accepts the `resumption` parameter in its beta Messages methods and can resume automatically, in which case the tool runner and the thread helper carry a paused turn forward for the application. A tool runner without automatic resuming halts at `max_tokens` or the server timeout.

Because an automatically resumed call hides several requests, its result takes one of three shapes.

**A finished turn.** The `usage` field adds up the whole turn rather than its final request. One exception matters for accounting: when more than one model served the turn, `usage` describes just the last of them, and the figures for all models are in `usage.iterations`.

**An unfinished turn.** The SDK hands back the turn as it stands when the turn reaches the limit you set or has no token. A block that was cut off is placed in `incomplete_content`. The `content` field can be empty, so code that reads its first element should check that one exists.

**An error.** When one of the resuming requests fails, the call returns that request's error. No token comes with it, which leaves nothing to resume from, and the application starts the turn again.

A handler for these calls therefore has three branches: record usage for a finished turn, inspect both `content` and `incomplete_content` for an unfinished one, and restart the turn after an error from a resuming request.